Forty-plus shadcn/ui components, every Radix UI dependency, `@/` path aliases and a Parcel bundling setup in `.parcelrc` are already in place when work on the artifact begins. So are Tailwind CSS 3.4.1 with shadcn/ui's theming system and a React + TypeScript base created via Vite. All of this is generated by one script, `init-artifact.sh`, which belongs to the web-artifacts-builder skill in Anthropic's anthropics/skills repository.

```bash
bash scripts/init-artifact.sh <project-name>
```